**`block.type` dispatch and absent thinking blocks (Python SDK)**

`block.type` identifies each content block in a Claude API response, with values such as `thinking`, `tool_use` and `text`. Matching on it makes a tool loop indifferent to whether thinking is present. That matters with `thinking={"type": "adaptive"}`, where a response may include no thinking block, for instance when it consists of a lone `tool_use` block.

```python
for block in response.content:
    match block.type:
        case "thinking" if block.thinking:
            print(f"[thinking] {block.thinking}")
        case "tool_use":
            print(f"[tool_use] {block.input['id']}")
        case "text":
            print(f"[text] {block.text}")
```